**Q: Where do I see whether spans are actually reaching my destination?**

With the Anthropic Terraform provider, look at `items.delivery_health.traces` in the `anthropic_telemetry_destinations` data source. It holds the most recent results of span deliveries to each destination in three read-only strings. `last_error` describes the most recent failed delivery and is null if no delivery has failed yet. `last_error_at` is the time of that failure and stays null until a delivery first fails. `last_success_at` is the time of the most recent successful delivery and is null if none has succeeded yet.

```hcl
data "anthropic_telemetry_destinations" "all" {}

output "last_success" {
  value = data.anthropic_telemetry_destinations.all.items[*].delivery_health.traces.last_success_at
}
```